Adding a note such as `// Vim keybindings in the prompt` above a key may seem like a helpful way to explain a Claude Code setting, but it doesn't belong in the saved file. Comments aren't accepted in Claude Code settings files. If you copy configuration from an annotated snippet, strip every comment line before saving, so that what ends up in `~/.claude/settings.json` or `.claude/settings.json` is comment-free, valid JSON.